**Which Claude Science plugin handles general research chores, like analyzing my data or hunting for grants?**

That's the plugin called **Claude Science**, found in the **Claude Science: Research and analysis** set within Claude. It covers the following:

- Running code on your data
- Finding papers and checking them
- Making figures
- Reading long PDFs
- Downloading public datasets from Zenodo
- Finding US federal funding opportunities on Grants.gov

Note the scope of the last item: the funding search is for US federal opportunities listed on Grants.gov. The plugin shares its name with the overall Claude Science offering, but it is one plugin among several, and the rest sit in **Claude Science: Life sciences**.